Someone learning observability from first principles may want to understand wide events, high cardinality and the core analysis loop, to see how events compare with metrics and logs, and to know how instrumentation connects to debugging. The Honeycomb plugin for Claude gathers these topics in a single skill, which is called `observability-fundamentals`.